An editor pastes a link to a trade publication in Slack and asks Claude to open it. Claude reports "blocked by the network egress proxy". The admin adds the site's hostname to the channel's bundle, but the retry fails the same way.

The message comes from Claude Tag's built-in fetch tool. In an Anthropic-hosted environment, pages Claude opens with that tool follow the network access setting of the channel's environment, the compute configuration its sessions run in. Domain entries and connectors apply to requests that go through Agent Proxy, not to these pages, so the new entry doesn't clear the block.

The fix is to give the channel an environment that allows the host. When it is unclear which route a failed request took, the admin can ask Claude in the thread how it tried to reach the host.